**When the session's menu offers no way to transfer it**

Aisha, a backend engineer with an Enterprise seat, has a Claude Code session half finished with a payments retry fix. She wants it folded into a longer effort, yet the session's menu has no entry for carrying it over.

She can still use Claude Code Projects, a public beta in which one conversation with Claude coordinates threads, each a separate session handling one task. When a session shows neither **Continue in project** nor **Move to project**, which is the case on Enterprise plans, she brings its work in herself.

First she starts a project from scratch or opens an existing one. Then she has two routes. She can describe the session's work in the project conversation. Or she can push the session's branch, add its repository to the project, and tell Claude the branch name, for example: "Continue the retry fix on branch fix-retries."